Two teams at a marketplace company each maintain an assistant. The seller-tools group wrote theirs in Python, and the storefront group wrote theirs in TypeScript. Both are adopting the same reference design, and their architect, Wen, asks whether the code will arrive the same way for each.

It will not. The `/review-commerce-agent` command in the commerce-builder Claude Code plugin converts an existing agent row by row onto the anthropics/commerce-agents reference, and each row of its conversion table names reference modules, such as `commerce_common/fencing.py` for third-party text. On Python, a row's module is imported from the reference package and the agent's own module is retired. In another language, the module is ported under the same name, as the `/scaffold-commerce-agent` command lays out. Wen's Python team therefore imports the module and drops its own version, while the TypeScript team gets a port that keeps the reference name.